`anthropic.BetaVaultCredentialUpdateParams` is passed to `client.Beta.Vaults.Credentials.Update` in the Go SDK to rotate an OAuth credential in a Claude Managed Agents vault (where MCP server credentials live), for instance once a token has been refreshed. It includes a `VaultID` field, because the positional argument of `Update` is the credential ID. `Credentials.New` differs: there the vault ID is positional.

```go
_, err = client.Beta.Vaults.Credentials.Update(ctx, credential.ID, anthropic.BetaVaultCredentialUpdateParams{
    VaultID: vault.ID,
    Auth: anthropic.BetaVaultCredentialUpdateParamsAuthUnion{
        OfMCPOAuth: &anthropic.BetaManagedAgentsMCPOAuthUpdateParams{
            AccessToken: anthropic.String("xoxp-new-..."),
            ExpiresAt:   anthropic.Time(time.Date(2026, time.May, 15, 0, 0, 0, 0, time.UTC)),
            Refresh: anthropic.BetaManagedAgentsMCPOAuthRefreshUpdateParams{
                RefreshToken: anthropic.String("xoxe-1-new-..."),
            },
        },
    },
})
```